**What the Receipts report leaves out on purpose**

The report from Receipts, the Claude Code impact-report plugin, deliberately omits three things: dollar figures, "hours saved" and any breakdown of spend by activity. Its README gives the reason. Each of them "would be a guess dressed up as a measurement, and one bad number discredits the rest of the page." What remains in the report is meant to survive someone pushing back on it.